**I assume that Claude, once connected through the Infor plugin, works with the access of whoever is using it rather than something broader. Is that right?**

Yes, that matches how the plugin is described. The Infor plugin's listing on the Claude marketplace says that everything happens "all within your own Infor permissions." The listing presents the plugin as a way to unlock Claude for Infor apps with Velocity Suite, and it names two kinds of use: getting live answers and taking action. The business areas it names are orders, inventory, production and finance. By the listing's account, both the answers and the actions in those four areas stay inside the Infor permissions that the individual user holds.